**Q: Since our org's Priority Tier contract is still active, our Managed Agents workloads get prioritized too, correct?**

They don't. Service tiers, the legacy Claude API mechanism that includes Priority Tier (prioritized handling for committed capacity) and standard tier (best-effort availability), aren't available in Managed Agents. Holding an active commitment doesn't change that. The place where your commitment takes effect is the Messages API, where requests to the committed model version use Priority Tier by default and the `service_tier` parameter controls whether they may. Plan Managed Agents workloads without counting on Priority Tier capacity. Buying an additional commitment isn't an option either, because Anthropic no longer sells them. If guaranteed capacity is the real need, contact Anthropic sales.